**Q: Our company has a parent organization with several linked Claude Enterprise orgs under it. Can one key check whether a connector is blocked in a particular child org?**

Yes, if it is a `read:compliance_org_data` or `read:org_audit` key created for all of the parent organization's linked organizations. With such a key, add the optional `organization_id` query parameter to `GET /v1/organizations/connector_request_blocks/{directory_connector_id}`. The call then reads that child organization instead of the organization the key was created in. Give the child's UUID or its `org_`-prefixed ID.

The `read:compliance_org_data` scope is accepted only while the Compliance API is enabled. Requests need `anthropic-beta: ce-connectors-2026-09-16`. The beta Connectors API is for Claude Enterprise organizations only, excluding Claude Platform (Claude Console) organizations and those with HIPAA readiness enabled.